A computer science student installed Claude Code with `npm install -g` inside WSL, the Linux environment on his Windows machine. The install finished, yet typing `claude` returns only `exec: node: not found`. He is puzzled, since he set up Node.js on this laptop months ago.

That earlier setup is the probable culprit: his WSL environment is likely using the Windows installation of Node.js. Two commands confirm it:

```bash
which npm
which node
```

A path beginning with `/mnt/c/` is a Windows binary, while Linux paths begin with `/usr/`. If he sees `/mnt/c/`, he needs a Linux copy of Node, installed either through his Linux distribution's package manager or through `nvm`, a tool for installing and switching Node versions. The error concerns npm installs of Claude Code in WSL and does not apply to the native installer.